**How do I turn Claude Tag back on in a Slack channel where it says it's disabled?**

You need to be an Owner or a Claude Tag admin of the Claude organization. Then:

1. Go to `claude.ai/admin-settings/claude-tag`.
2. Under **Claude's access**, open the **Channels** tab and select the channel.
3. On the channel's **General** tab, turn on **Enable Claude Tag in this channel**.

Mention Claude in the channel afterward; a reply confirms the fix. These steps assume per-channel switches. If the **Slack** page shows a single **Respond in channels** switch instead, check that one. The channel switch also won't clear the Enterprise Grid notice that starts "Claude is off in channels shared across your Slack workspaces", which needs **Respond in all channels** on the **Slack** row.